`agent_proxy_forward_complete` lines in the log of Claude Code's self-hosted Agent Proxy carry an `http_status` field. When these lines repeat with `http_status` 401, one cause is a bundle credential for `api.anthropic.com`. The same symptom can come from that host appearing in a bundle's allowed domains when the runner registers directly. To fix it, remove `api.anthropic.com` from both the credentials and the allowed domains of your bundles.